**The scheduler reported success, but the course packs are missing**

An online school's scheduler marks a job green as soon as its batch of requests is accepted. After the switch to Claude Sonnet 5.6, the job stayed green while the longest course packs never arrived. Those requests had `max_tokens` set to 200,000.

Batch creation doesn't catch this mistake. When a batch holds Claude Sonnet 5.6 requests with `max_tokens` above 128,000, the API creates the batch anyway, and each request over the limit ends with an `errored` result. A successful submission therefore says nothing about whether the limit was respected.

The developer should keep `max_tokens` at 128,000 or less, divide the long packs among several requests, and have the scheduler look at each request's result. Sending the `output-300k-2026-03-24` beta header won't help, because it doesn't raise Claude Sonnet 5.6's output limit.